A tech lead gets a code-quality complaint on a line he added to Anthropic's Java client library, while older code nearby that looks similar draws none. He wants to find where the rules are defined and why the older code might be treated differently.

The anthropics/anthropic-sdk-java repository uses detekt for static analysis, and its configuration has two parts. One is an allowlist at `config/detekt/detekt.yml`. The other is a set of custom Java-interop rules in `anthropic-java-detekt-rules`. Those are the two places to look for the rule behind his complaint. As for the older code, CONTRIBUTING.md says pre-existing findings are baselined per module under `config/detekt/`, where a baseline is a record of findings that were already present. He can look in that module's baseline to see whether the older lines are recorded there.